`opusplan` is a Claude Code model alias that switches models automatically. In plan mode it uses `opus` for complex reasoning and architecture decisions, and in execution mode it moves to `sonnet` for code generation and implementation. The Opus planning holds up to 200K tokens of conversation. Past that point plan mode uses `sonnet` as well, and running `/compact` lets you plan with `opus` again.

```
/model opusplan
```